**New to this. I'm on Anthropic Java SDK 2.8.0 and context management is there, but I want to clear thinking as well, and try Agent Skills. Do I need to upgrade?**

Yes, both came two releases later. Version 2.8.0 (2025-09-29) of the Anthropic Java SDK added support for Claude Sonnet 4.5 and for context management features, and it exposed a sleeper option on the client. The ability to clear thinking in context management was added in 2.10.0 (2025-10-29), and the same release added support for Agent Skills. Upgrading from 2.8.0 to 2.10.0 or later gets you the two features you are missing.